**Q: The PaidSync plugin is marked "Verified" in the Claude marketplace. That means Anthropic built it, correct?**

It doesn't. The plugin is made by PaidSync. "Verified" is its developer tier, and that label means the plugin comes from a developer whose identity Anthropic has verified. The label is a statement about who the developer is, and here the developer is PaidSync. If you are looking for the plugin by category, the Claude marketplace files it under three: Marketing, APIs and Finances.